A report generator written in Python might request up to 128000 tokens from `claude-opus-5-6` and print nothing until the whole response is in. The Anthropic Python SDK handles this by streaming the Messages API request and handing back the assembled `Message`, with no per-event code:

```python
client = anthropic.Anthropic()

with client.messages.stream(
    model="claude-opus-5-6",
    max_tokens=128000,
    messages=[{"role": "user", "content": "Write a detailed analysis..."}],
) as stream:
    message = stream.get_final_message()

for block in message.content:
    if block.type == "text":
        print(block.text)
```

The line that does the assembling is the call to `get_final_message()` on the open stream.